**Q: New here. Why is the comment period for changing MCP's governance rules five days? It seems oddly specific.**

The number was tied to the project's meeting rhythm. SEP-2085, the Model Context Protocol Process SEP created on 2025-12-05, reasoned that five days allows for at least one meeting cycle while still enabling timely decisions. It made that point in the context of the regular bi-weekly Core Maintainer meetings. Five days is a minimum that must pass before voting, giving affected parties a chance to review the amendment and offer input. The Core Maintainers then decide by recorded vote. As a Final SEP, it is preserved as accepted, without later changes.